Agent Skills, the folders of instructions, scripts, and resources that Claude loads when needed, were introduced along with a note on what Anthropic planned next. The company said it was working toward two things: simplified skill creation workflows and enterprise-wide deployment capabilities. Its stated aim was to make it easier for organizations to distribute skills across teams.